One catch-all "too much text" handler covers every size problem in an email-thread digest app, and its developer wonders why some oversized jobs fail instantly while others come back with partial digests. The Claude API distinguishes two situations.

In the first, the thread by itself is larger than the model's context window. Every Claude model rejects that with a 400 `invalid_request_error` ("prompt is too long"), so the input has to shrink.

In the second, the thread fits, but input tokens plus `max_tokens` add up to more than the window. Claude 4.5 models and newer accept the request and stop with `stop_reason: "model_context_window_exceeded"` only if generation reaches the limit. Earlier models return a validation error by default, unless the request opts in with the `model-context-window-exceeded-2025-08-26` beta header. The digest app needs a separate code path for each case.